An invoice-collection agent clicks "View statement" on a vendor portal, and the page pops open another tab. The developer wants to report that side effect. Her serializer also writes an empty list for side effects on quiet calls, and those requests get rejected.

In the browser use tool (`browser_toolset_20260801`), the application reports tab state in a `browser_state` block, whose `state_changes` field carries a call's side effects. It holds download events, plus a `tab_opened` entry for each tab the call opened that is still open when the call completes. That entry's `tab_id` must also appear in `tabs`:

```json
{
  "type": "browser_state",
  "tabs": [
    { "tab_id": "tab-1", "title": "Portal", "url": "https://example.com/portal", "active": true },
    { "tab_id": "tab-2", "title": "Statement", "url": "https://example.com/statement" }
  ],
  "state_changes": [{ "type": "tab_opened", "tab_id": "tab-2" }]
}
```

When nothing happened, omit `state_changes` entirely, because an empty array is rejected.